**Tracing each feature to the drawing in claude-for-manufacturing**

No feature may enter a claude-for-manufacturing geometry estimate without a pointer to where it was read, either a view and zone or a note number, held in `source_ref`. The same row must also say what kind of thing it is in `type`, whether a face, pocket, through-bore, hole pattern, fillet, chamfer, slot or thread. It needs a `count`, a `dimension` copied as read with its units, a `tolerance_driver` and a `reading_basis` as well. A patterned set takes a single row, just like a lone feature. These rows form the contract's Features block.